On one channel, a person adjusts the reply mode by hand and it saves, then tries to alter the guest policy or turn Claude off and is refused both times. That pattern matches Claude Tag read-only mode, tied to the beta Claude Tag API for Claude Enterprise organizations. The mode allows manual edits to `reply_mode` and refuses them for `guest_policy` and `enabled`. The same holds on group direct messages, workspaces, and the Slack defaults (the **Slack** page of Claude Tag in claude.ai), with no exemption for organization owners.